Architecture, system design and strategic decisions are where engineers are concentrating their own expertise as they move from writing code to coordinating the AI agents that write it, in Anthropic's description. The company ranked this among the most significant changes to the software development lifecycle since the graphical user interface. That comparison comes from "Eight trends defining how software gets built in 2026," the article on agentic coding trends that Anthropic published on January 21, 2026.